**Q: No HubSpot staging here. The social-content-engine skill gives me a CSV I can load into Buffer, yes? What columns?**

Yes. When HubSpot staging is not available, the social-content-engine skill in Anthropic's Small Business plugin falls back to exporting a CSV meant for import into Buffer, Later or the scheduler of your choice. It has six column headers, shown here with the skill's example row:

```
Date,Time,Channel,Caption,ImageURL,Status
2026-06-03,10:00 AM CDT,Instagram,"Summer Sale: 30% off candles ☀️ ...",https://canva.com/export/...,Scheduled
```

A row gives the date and time of a post, its channel, the caption text, the image URL and a status. Claude is told to give you the file path once the CSV is prepared.